An engineering manager opens a comparison of bracket designs and notices that the heaviest, most expensive option sits at the top of the ranking. No error appeared, and the numbers in every row look correct. She needs to know where such a result could come from.

The variant manifest contract in the claude-for-manufacturing plugin, which governs what the `design-space-explore` skill hands to the `trade-study-report` skill, names a likely cause: criterion direction. Each criterion in a trade study needs its own direction, because some are lower-is-better, such as mass and cost, while others are higher-is-better. The contract warns: "Getting this wrong silently inverts the result." The manifest holds only measured properties, and `trade-study-report` loads direction separately with the trade study matrix. Her check is to confirm, criterion by criterion, that mass and cost are marked lower-is-better.